**I'm filling in the identity provider form for our self-hosted Claude Managed Agents console. Do I paste the same URL into the redirect field and the CORS field?**

Not quite: the two values differ by one character. Both go on the application that you registered for the terminal login, which the console also uses to sign people in. For a server at `cma.example.com`:

```
Redirect URI:        https://cma.example.com/
Allowed CORS origin: https://cma.example.com
```

The redirect URI, added as the application's second one, ends in a trailing slash. The origin that you allow for cross-origin (CORS) requests has no slash at the end. The console's sign-in setup includes both, so don't stop after the redirect URI.